**Showing the replacement character on purpose in a Claude Code artifact**

An artifact page may need to display the replacement character deliberately, for example on a page explaining text encodings. Typing the character itself into the file makes Claude Code reject the publish before anything is uploaded, with a message pointing to the line and column of the `U+FFFD`. To get it onto the page, put `&#xFFFD;` in the HTML wherever the character should show.